**I'm new to plugins. Once I've installed Serena, do I need to call its tools by name, or can I just ask Claude for what I want?**

You can just ask. After Serena, the semantic code analysis plugin in the Claude marketplace, is installed, Claude gains its semantic code tools automatically. From there you ask Claude to find where a symbol (a class, function or method) is defined, to locate references across your codebase, or to make a targeted edit. Serena's listing gives three example prompts: "Find all references to the UserService class", "Show me where the authenticate function is defined" and "Insert a logging statement after the validateInput method". Each is a plain request that names the code you care about, with no tool name in it.